A program manager tracks a launch by tickets and milestones. Most pull requests carry a ticket code, but one is titled only "fix flaky test", and she wants to know where it will land on the status page.

The project-artifact skill in anthropics/claude-plugins-official, used from Claude Code, maps PRs to workstreams (the strands of work the page tracks) through the project's own branch or PR-title conventions and the tracker's milestones. Its examples are a branch named like `<user>/abc-12-...` or a title containing `(ABC-12)`. PRs with such markers go under the matching workstream.

When a PR has no confident match, the skill puts it in a catch-all row with its basis noted, not into a guessed workstream. If nothing ties her flaky-test PR to a workstream, that row is where she will find it.